**If I list a whole cohort in my nf-core/sarek samplesheet and pick HaplotypeCaller, I assume it calls the samples jointly on its own. Is that so?**

No, joint calling has to be requested. The `--joint_germline` parameter, which turns on joint calling for cohorts, defaults to false. According to the sarek 3.7.1 reference in Anthropic's Bio-Research plugin, joint germline calling across a cohort uses this pair of options:

```bash
--tools haplotypecaller --joint_germline
```

Here `haplotypecaller` is GATK HaplotypeCaller, one of the germline callers. Add both options to your `nextflow run nf-core/sarek` command to get the joint mode.